**What a global OpenTelemetry registration supplies for Claude calls in Java**

Registering OpenTelemetry globally for the Anthropic Java SDK means supplying two objects, not one. A tracer provider is the first. A propagator is the other, and the application names it itself because a code-built OpenTelemetry for Java instance comes with none registered. Both are attached to `OpenTelemetrySdk.builder()` ahead of `.buildAndRegisterGlobal()`, using these two lines:

```java
.setTracerProvider(tracerProvider)
.setPropagators(ContextPropagators.create(W3CTraceContextPropagator.getInstance()))
```

The propagator in this setup is `W3CTraceContextPropagator`, obtained through `getInstance()`.